**Product spec: a "New outcome" form for Claude Managed Agents**

This form lets an operator give a goal to a session in Claude Managed Agents (beta, `anthropic-beta: managed-agents-2026-04-01`). On submit, the backend produces one `user.define_outcome` event.

**Task field.** Free text, mapped to `description`. The placeholder reads "Build a DCF model for Costco in .xlsx".

**Rubric field.** The event must include a `rubric`, so the submit button stays disabled until one is supplied. A toggle offers the two accepted shapes. "Type it" produces `{type: "text", content}`, and "Use a file ID" produces `{type: "file", file_id}`.

**Iterations field.** Optional, mapped to `max_iterations`. The input stops at 20, the highest value allowed. When the operator leaves it blank, the backend omits the key and the platform default of 3 applies, which the helper text states.

The backend builds the event in Python:

```python
def outcome_event(description, rubric_text=None, file_id=None, iterations=None):
    if file_id:
        rubric = {"type": "file", "file_id": file_id}
    elif rubric_text:
        rubric = {"type": "text", "content": rubric_text}
    else:
        raise ValueError("rubric is required")
    event = {"type": "user.define_outcome",
             "description": description,
             "rubric": rubric}
    if iterations is not None:
        if iterations > 20:
            raise ValueError("max_iterations is at most 20")
        event["max_iterations"] = iterations
    return event
```

**Confirmation panel.** Once sent, the event comes back as an echo that carries `outcome_id` and `processed_at`. The form has no inputs for these fields. The panel displays both values from the echo and stores them beside the operator's submission.